**Decision guide: diagnosing a wrong answer from an analytics agent**

Anthropic's article of June 3, 2026, "How Anthropic enables self-service data analytics with Claude," attributes an overwhelming majority of inaccurate responses from analytics agents to three failure modes. Anthropic minimizes them mainly through its agentic data stack, in which each layer exists primarily to attack one or more of the three.

**Did the agent choose among several plausible fields and pick badly?**
This is concept-to-entity ambiguity, written "concept <> entity ambiguity" in the article. The agent faces hundreds of viable options, out of potentially millions of fields, and cannot select those that best answer the user's question. A count of active users, for example, depends on which actions qualify as "active," on whether fraudulent users are counted and on the lookback window. The matching layers are data foundations and sources of truth, which shrink the space of plausible entities until a single governed answer remains.

**Did something change underneath the agent?**
This is data staleness. Data sources, business definitions and schemas change constantly, so assets and agent knowledge go stale and begin returning subtly wrong answers. Maintenance and validation processes are the matching layer, and in the authors' words they "keep everything from rotting as the business changes."

**Was the right information available but overlooked?**
This is retrieval failure. The information may be in the data model and properly annotated, yet the search space is so vast that the agent simply doesn't find it. Skills are the matching layer, and their job is to make sure the agent reliably finds the governed answer and uses it correctly.